**When the Zoom plugin's Linux Meeting SDK bot aborts around joining**

Two checks around the join step end the Zoom plugin's Linux Meeting SDK bot example with exit code 1. The first fires when the REST API lookup yields empty meeting info or an empty OBF ("on behalf of") token. The second fires when the join does not succeed. Between the checks, the meeting number, password, token and a display name such as `"Transcription Bot"` are passed to `joinMeetingWithRetry`.

```cpp
MeetingInfo meetingInfo = fetchMeetingInfoFromAPI(MEETING_ID);
string obfToken = fetchOBFTokenFromAPI(USER_ID);

if (meetingInfo.empty() || obfToken.empty()) {
    cerr << "ABORT: Failed to get meeting info or OBF token" << endl;
    return 1;
}

MeetingBot bot(config);
bool joined = bot.joinMeetingWithRetry(
    meetingInfo.number,
    meetingInfo.password,
    obfToken,
    "Transcription Bot"
);
```